To reach raw audio and video after joining a meeting, a Linux bot follows a fixed order in the Meeting SDK Bot (Linux) guide of the partner-built Zoom plugin. It waits for the in-meeting status, obtains the recording controller and rejects a null pointer, checks permission, turns raw recording on, and only then subscribes to media. A result other than `SDKERR_SUCCESS` from the permission check or the start call ends the sequence. The trigger is:

```cpp
void onMeetingStatusChanged(MeetingStatus status, int iResult) {
    if (status == MEETING_STATUS_INMEETING) {
```

The calls, in order, are `meetingService->GetMeetingRecordingController()`, which returns an `IMeetingRecordingController`, then `CanStartRawRecording()` and `StartRawRecording()`.